A general counsel whose retail company has staff in several states is reviewing how a new absence gets recorded. He wants to know where the amount of time off allowed comes from when a cashier in one state and a buyer in another both go out.

The log-leave skill in the employment-legal plugin, from Anthropic's claude-for-legal repository, draws that figure from the plugin's configuration file:

```
~/.claude/plugins/config/claude-for-legal/employment-legal/CLAUDE.md
```

The skill's first instruction has Claude read two parts of this file, the jurisdiction table and the Systems section. After asking its intake questions, Claude uses the jurisdiction table to look up the applicable leave entitlement, in hours or weeks, for that leave type in that employee's jurisdiction. The cashier's entitlement and the buyer's are therefore each looked up according to the kind of leave and the place where each person works.